Claude Desktop v1.52386.6, released on 2026-09-13, updated the Claude Code CLI that ships bundled inside the desktop app to version 2.1.270. The update appeared among the release's General changes. The same release reported no user-facing changes for Cowork and none for third-party (3P) deployments of Claude Desktop.